A first test of a new Claude API client in Go is usually one short prompt. The prompt text is wrapped by `anthropic.NewTextBlock`, turned into a user turn by `anthropic.NewUserMessage`, and placed in a slice of `anthropic.MessageParam`. A model id, here Claude Opus 5.6, and a `MaxTokens` value of 16000 complete the parameters. The Go SDK method that submits everything, and whose `err` must be inspected afterward, is `client.Messages.New`.

```go
client := anthropic.NewClient()
response, err := client.Messages.New(context.Background(), anthropic.MessageNewParams{
    Model:     "claude-opus-5-6",
    MaxTokens: 16000,
    Messages: []anthropic.MessageParam{
        anthropic.NewUserMessage(anthropic.NewTextBlock("Which planet is closest to the Sun?")),
    },
})
if err != nil {
    log.Fatal(err)
}
```